A design studio's admin limited how Claude behaves in Slack channels with outside guests. Now a project lead mentions Claude and gets back: "Claude can't check this channel for guests because it's missing the required Slack permission (users:read)."

Two conditions produce this Claude Tag message together. First, the setting **How should Claude work in channels with guests** is set to **Restrict** or **Channel only** for the channel's scope, the level whose settings apply to that channel. Under either value, Claude checks the channel for guests before replying. Second, the workspace's install of the Claude Slack app predates the `users:read` permission that this check needs. A Slack workspace admin grants it by re-approving the app from Claude for Slack, without uninstalling first.